# Three ways to lower a Claude Opus 5.6 bill, and what each one touches

At base rates, Claude Opus 5.6 costs $4 per million input tokens (MTok) and $20 per million output tokens. Where the savings lie depends on which side of the bill is large.

**Batch API: both sides.** Batch requests are 50% off, which gives $2 for input and $10 for output. Since output is five times the price of input, jobs that write a lot gain the most in dollars. Batching does not bring the 300k output allowance to this model, though. The `output-300k-2026-03-24` beta header on the Message Batches API covers Claude Opus 4.6, 4.7, 4.8, 5 and 5.5, Sonnet 4.6, 5 and 5.5, and Haiku 5.5, and the list omits Opus 5.6, Sonnet 5.6 and Fable 5.2.

**Prompt caching: repeated input.** Writing content to the cache costs $5 / MTok for the 5-minute option or $8 / MTok for the 1-hour option, both above the $4 base. Reading it back costs $0.20 / MTok. Content that is written and never read ends up dearer than uncached input.

**A cheaper model: everything.** Claude Sonnet 5.6 is half the price at $2 / $10, and Claude Haiku 5.5 starts from $0.10 / $0.50. Claude Fable 5.2 goes the other way at $8 / $40. All four models keep the 1M context window and 128K max output.

After a model change, recompute cache reads from that model's own percentage of base input. It is 5% on Opus 5.5, Opus 5.6, Sonnet 5.5 and Sonnet 5.6, 2.5% on Fable 5.1, Fable 5.2, Mythos 5.1 and Mythos 5.2, and 10% otherwise. That works out to $0.10 / MTok on Sonnet 5.6 and $0.20 / MTok on Fable 5.2.